**Q: I'm new to claude-for-legal. When I start an expansion to a new country, what does Claude read before it gets going?**

Two things, in a set order. The `expansion-kickoff` skill in the employment-legal plugin of Anthropic's claude-for-legal repository tells Claude to begin with the plugin's configuration file:

```
~/.claude/plugins/config/claude-for-legal/employment-legal/CLAUDE.md
```

Claude takes the jurisdictional footprint and the escalation table from it. Those come from the plugin's cold-start interview, which asks which states and countries you have employees in and builds a jurisdiction-aware escalation table. The second step is to load the `international-expansion` reference skill and run its full workflow.